A gym chain's class-booking assistant spans several services: Ruby for the member site, Go for scheduling, Java for billing. One engineer searches every repository for the same setting names before a move to Claude Opus 5.6 and finds suspiciously few matches.

The SDKs spell the thinking settings differently:

| API field | Other spellings |
|---|---|
| `thinking` | `Thinking` (C#, Go) |
| `display` | `display_` (Ruby), `Display` (C#, Go) |
| `max_tokens` | `maxTokens` (Java, PHP), `MaxTokens` (C#, Go) |
| `budget_tokens` | `budgetTokens` (Java, PHP), `BudgetTokens` (C#, Go) |

Search for each spelling. Claude Opus 5.6 rejects thinking budgets with a 400 error, so replace every budget with adaptive thinking and an effort level. Check the output limit, since thinking tokens count toward it. Set the display field wherever a service should show summaries, because `thinking` blocks are empty by default.